Consolidation, in Claude Managed Agents, means merging a session's live stream with its history on every connection, whether it is the first or a reconnect. The order in the Python SDK is fixed:

```python
stream = client.beta.sessions.events.stream(session_id=session_id)
history = client.beta.sessions.events.list(session_id=session_id)
```

Opening the stream before requesting history makes the two overlap. The client then emits the history events, followed by the stream events, and discards any event whose `event.id` it has already emitted.